A board-game café offers two helpers on its table tablets, both using the Claude API. The referee settles disputes by picking "legal," "illegal" or "house rule" for a move. The teacher explains how a new game is played. The developer would like to speed up both by lowering one number.

That number is `max_tokens`, the hard limit on the length of a generated response. It is a blunt latency technique: once the response reaches the limit, the API cuts it off, perhaps mid-sentence or mid-word, and post-processing might be required.

It is usually most appropriate for multiple-choice or short-answer responses where the answer comes right at the beginning. The referee fits, provided its prompt asks for the verdict first. The teacher does not, because a cutoff would drop the final rules. For that helper, the better route is asking Claude in the prompt to be concise.